**Q: I called `client.Beta.Files.GetMetadata` in Go expecting my file's bytes, but I got a struct. Isn't that the "get file" call?**

It gets the file's description, not its content. In the Anthropic Go SDK's beta Files API, `GetMetadata(ctx, fileID, anthropic.BetaFileGetMetadataParams)` requests GET /v1/files/{file_id} and returns `*anthropic.BetaFileMetadata`. The content sits behind a different method, `client.Beta.Files.Download`, which takes the same file ID plus `anthropic.BetaFileDownloadParams` and requests GET /v1/files/{file_id}/content. `Download` hands you a raw `*http.Response`, so you read the bytes from the body yourself:

```go
resp, err := client.Beta.Files.Download(ctx, fileID, anthropic.BetaFileDownloadParams{})
if err != nil {
	return err
}
defer resp.Body.Close()
data, err := io.ReadAll(resp.Body)
if err != nil {
	return err
}
_ = data
```